**No breaking changes intended, but second in priority**

Remaining fully functional, with no breaking changes, is Anthropic's intention for the compatibility layer that lets an OpenAI SDK call Claude. That intention has a limit, because Anthropic's priority is making a different interface reliable and effective. Developers who want citations in answers, PDF processing, prompt caching, thinking and the rest of the full feature set should build on that interface, the native Claude API.